# Worked example: three days of hourly usage, one day per page

An administrator wants hourly Claude API token usage for the last three days from the Messages Usage API, the `usage_report/messages` endpoint of Anthropic's Admin API. Calls need an Admin API key (`sk-ant-admin...`).

**The arithmetic.** Usage arrives in time buckets, and `limit` sets how many buckets one page contains. With `bucket_width: "1h"` and `limit: 24`, a page covers one day. Three days therefore arrive as 3 pages of 24 buckets, 72 in all.

**Moving between pages.** Each response has a `has_more` flag. When it is true, the response's `next_page` value goes into the `page` query parameter of the following request, and every other parameter stays the same. The Python loop below follows the Claude Cookbook's `fetch_all_usage_data`:

```python
import os
import requests

URL = "https://api.anthropic.com/v1/organizations/usage_report/messages"
HEADERS = {"anthropic-version": "2023-06-01",
           "x-api-key": os.getenv("ANTHROPIC_ADMIN_API_KEY")}

def fetch_all_usage_data(params, max_pages=10):
    all_data, page_count, next_page = [], 0, None
    while page_count < max_pages:
        current_params = params.copy()
        if next_page:
            current_params["page"] = next_page
        try:
            r = requests.get(URL, headers=HEADERS, params=current_params, timeout=30)
            r.raise_for_status()
            response = r.json()
            if not response or not response.get("data"):
                break
            all_data.extend(response["data"])
            page_count += 1
            if not response.get("has_more", False):
                break
            next_page = response.get("next_page")
            if not next_page:
                break
        except Exception as e:
            print(f"Error on page {page_count + 1}: {e}")
            break
    return all_data
```

The loop ends on empty `data`, a false `has_more`, an absent `next_page`, an error, or the `max_pages` cap, which defaults to 10.

**Totals.** The cookbook's run retrieved all 72 buckets and summed `uncached_input_tokens` and `output_tokens` over every result, reaching 1,336,287 tokens. That sum omits `cache_read_input_tokens`, a separate count in each result, as well as cache creation tokens.